**Where to find the steps when authorship is unclear to Claude Approvals**

A Claude Approvals rule with `"!pr/authors"` has a seat that excludes authors, which a maintainer with write access who isn't a known author can fill by approving. On a pull request from a fork or an outside contributor, the check can report that it doesn't know who the authors are. The steps to follow are in the summary of the **Claude Approvals** check. You recognize this case by the check's title, which reads **Cannot tell who wrote this change**.